Researchers in Dr. Okafor's lab run coding sessions on a remote machine and pull results back to their laptops. The lab's administrator, Ben, wants to decide which files can be copied down.

Claude Desktop v5.11492.0 (2026-11-12) added `remoteFileDownloads`, in beta, for third-party (3P) deployments, which use the organization's own model provider. It controls which files users can download from an SSH host or from WSL in Code sessions. With the setting unset, users can download documents, images and small text files, so Ben may not need to change anything if reports and plots are all that the lab fetches.

If he does want a different rule, he reads the setting's help before putting it in an MDM (device management) profile. The release warned that devices can lose settings or WSL sessions.